A coding agent has set up an eval for a Claude-based invoice-categorising tool. The very first run stops with exit code 2 before producing scores, and the developer suspects a broken script.

This is the expected behaviour of `runner-scaffold.mjs`, the eval runner template from the claude-api skill. It has a harness-integrity gate, a check that records a sha of the runner and related files so that changes to them are detected. The first run exits with code 2 until the user has run the scaffold once with `--approve-harness`:

```bash
node runner-scaffold.mjs --approve-harness
```

The approval belongs to the human user. The coding agent should not pass that flag to get past the exit, so here the developer runs the command personally. `bun` works in place of `node`.